Hoping to ship on something past the beta stage, the developer of a crossword-editing agent considers swapping models, guessing that tool-call controls might be final on an older one such as `claude-sonnet-4-6` and still experimental on `claude-opus-5-6`.

Swapping would change nothing. Permission policies in Claude Managed Agents, which control which agent, MCP and custom tool calls can run, are in beta on every model. They require the beta header `managed-agents-2026-04-01`.

In the Managed Agents API, permission policies are always on, so there is no separate activation step. The developer's decision is which policy to set in the agent's `tools` configuration: `auto` lets the server allow, deny or ask; `always_ask` makes each call wait for approval; and `always_allow` runs calls without a check. For most tools, `auto` is the recommended choice.